An operations manager, Luis, reviews asks for more budget in his company's ticket system. He wants the ticket's yes and no buttons to carry the decision through to Anthropic without a second manual step.

In the Anthropic Python SDK, a spend limit increase request is decided with `approve` or `deny`, each taking the request's ID.

```python
# client: an Anthropic Python SDK client
requests = client.organization.spend_limits.increase_requests
if manager_said_yes:
    result = requests.approve(spend_limit_increase_request_id, **params)
else:
    result = requests.deny(spend_limit_increase_request_id, **params)
```

`approve` POSTs to /v1/organizations/spend_limit_increase_requests/{spend_limit_increase_request_id}/approve, and `deny` POSTs to the same path ending in `/deny`. The two branches return different types. Approval gives an `IncreaseRequestApproveResponse`, and denial gives a `SpendLimitIncreaseRequest`. The code behind Luis's buttons should handle each result separately instead of assuming one shape.